Advisor calls, the requests an executor model makes to a second model for guidance, use no prompt cache in Anthropic's internal agentic-coding benchmark and are priced from their recorded tokens. Agent-loop requests are priced another way: the prior prompt counts as a cache read, and the new tokens count as a 5-minute cache write. Every cost is stated per attempt at list prices, matching how a customer's organization on the Claude Platform is metered.